**A newly uploaded skill is waiting or blocked in Claude Enterprise**

A third-party skill (a workflow package for Claude) that you just uploaded or edited may be unable to run for about one to two minutes, the time most checks for malicious content take. Should it end up blocked, it stays unusable until the flagged problem is fixed and the skill is uploaded again. This happens for Enterprise plan users whose organization has turned on skill scanning.